On Monday morning an inside sales rep has three items waiting: one company has just begun evaluating the product, another's evaluation period is about to run out, and a third has filed several requests for help. What does each one ask of him?

The signals guide in the Common Room plugin's account-research skill treats all three as 1st-party product signals. "Trial started" means active evaluation, which is time-sensitive and should be prioritized. "Trial nearing expiry" means a decision point is approaching and calls for immediate action. "Support tickets opened" points to potential friction, and the advice is to check for patterns. He therefore acts at once on the expiring trial, puts the new trial high on his list, and reads through the third company's tickets to see whether the same trouble keeps recurring.